A developer at a kayak tour company, Ines, already has a `getWeather` function in her TypeScript codebase. She wants Claude to be able to request it, with the declaration and the code that runs kept together in one place.

The beta tool runner in the Claude TypeScript SDK works this way. The runner manages the exchange of tool calls and results, and each tool is defined with `betaZodTool()`, using a schema written in Zod, a library for declaring and validating the shape of data (version 3.25.0 or later):

```typescript
import { betaZodTool } from "@anthropic-ai/sdk/helpers/beta/zod";
import { z } from "zod";

const getWeather = (city) => `${city} today: 34F, snow flurries`;

const weatherTool = betaZodTool({
  name: "get_weather",
  description: "Get today's current weather for a city.",
  inputSchema: z.object({
    city: z.string().describe("The city to check"),
  }),
  run: async ({ city }) => getWeather(city),
});
```

The hardcoded `getWeather` stands in for her real lookup. The `description` is what Claude reads when deciding whether to call the tool, `inputSchema` declares the `city` string, and `run` wraps her existing function.